**Will strict tools and JSON outputs keep working on Claude Fable 5.2 in our CMEK organization?**

*We use customer-managed encryption keys, and our Claude Opus 5 requests rely on `strict: true` and `output_config.format`. Can I just swap the model ID?*

No. In an organization with customer-managed encryption keys (CMEK), Claude Opus 5 supports structured outputs, but Claude Fable 5.2 does not. That rules out both forms you use: strict tool use, which is `strict: true` on a tool, and JSON outputs, which is `output_config.format`.

Before you send those Messages API requests to `claude-fable-5-2`, take `strict: true` off your tools and delete `output_config.format`. Then add validation in your own code, so that your application checks the output Claude Fable 5.2 returns before using it.